Long-haul driver Tobias mostly talks to Claude from his phone at rest stops, on a Pro plan. His daughter showed him on her laptop how to stop location from shaping search results, and he wants to know where the equivalent control lives for the phone.

For non-web surfaces of Claude's consumer products (Free, Pro and Max, for example), Claude's access to location data is managed at the device level. The Claude mobile app is one such surface, and the browser extension is another. Tobias therefore controls what location access the app has on the phone itself. The privacy dashboard that his daughter showed him is where a user disables location use for enhancing product features like web search.

Neither control affects Anthropic's mandatory country/region-level inference for security and anti-abuse, which cannot be toggled off.